**Teaching the security reviewer your threat model**

Suppose a web service has role-gated admin routes and you want Claude Code's security reviews to know that. Write the expectations as ordinary sentences:

```markdown
- All routes under `/admin` must call `require_role("admin")` before any database read.
- Use `crypto.timingSafeEqual` for token comparison instead of `===`.
```

Save them in your project as `.claude/claude-security-guidance.md`. The security-guidance plugin's end-of-turn and commit reviews then read them as extra context next to the built-in vulnerability checklist. Findings from that checklist keep appearing even if you add a line asking the reviewer to ignore a class of vulnerability.